**When is Terraform the right tool for Claude Platform resources, and what's the catch?** *Our team already plans and applies everything else that way.*

Your situation is the one it fits. The Anthropic Terraform provider manages Claude Platform resources as code, so a change to one of them is reviewed, planned and applied through the same workflow as the rest of your infrastructure.

The catch is its beta status. While the beta lasts, resource types and their arguments can change. The safeguard is to commit your Terraform lock file to the repository. With the lock file committed, your team chooses the moment to take on those changes and can schedule any configuration edits that they require.